The Vanta plugin for Claude supports three tasks around compliance tests on Vanta's security and compliance platform. Users can list the tests that are failing, get remediation context that is specific to a given test, and fix failing tests with code changes. All three are done directly from the user's Claude session.